Eight intent codes are valid on a FHIR MedicationRequest: `proposal`, `plan`, `order`, `original-order`, `reflex-order`, `filler-order`, `instance-order` and `option`. Its status field also has eight options, namely `active`, `on-hold`, `cancelled`, `completed`, `entered-in-error`, `stopped`, `draft` and `unknown`. A developer validating these two fields finds both value sets in the fhir-developer-skill, published by Anthropic within Claude for Healthcare in the anthropics/healthcare repository.